# Worked Example: Planning a Test Pass for a Zoom Meeting SDK for Web Site

A team is about to test a site that embeds the Zoom Meeting SDK for Web. It uses the browser support reference from the Zoom plugin, a partner-built Claude plugin in the anthropics/knowledge-work-plugins repository.

**Choosing browser versions.** The support window is the current release plus two earlier ones. Suppose the current releases are Chrome 140, Firefox 130, Safari 18 and Edge 130. The team then tests Chrome 138 to 140, Firefox 128 to 130, Safari 16 to 18 and Edge 128 to 130.

**Classifying the devices on the shelf.** The iPad gets the same support as iOS Safari. The Android tablet matches Android browsers. The Microsoft Surface counts as a Windows desktop browser, and the Chromebook is treated like desktop Chrome.

**Reading a Samsung version number.** One phone reports Samsung Internet 21.0. That browser is Chromium-based with its own versioning scheme, and 21.0 maps to Chromium 111. A phone on 20.0 would be at Chromium 106, and one on 22.0 at Chromium 118.

**Checking the site's Content Security Policy (CSP).** The site already sends CSP headers, so they have to allow the Zoom SDK. The team compares its two longest directives with the reference policy:

```
script-src 'self' 'unsafe-inline' 'unsafe-eval' https://zoom.us *.zoom.us dmogdx0jrul3u.cloudfront.net blob:;
connect-src 'self' https://zoom.us https://*.zoom.us wss://*.zoom.us;
```

It then checks the shorter ones: `default-src 'self'`, `base-uri 'self'`, `worker-src blob:` and `style-src 'self' 'unsafe-inline'`. The last three directives, `img-src`, `media-src` and `font-src`, each take the value `'self' https:`.